# Lecture notes: contract, references and runtime signal in HIPAA readiness

HIPAA readiness is a Claude API data handling arrangement, enforced at the organization level, for processing protected health information (PHI) under a Business Associate Agreement (BAA). Three layers tell a developer what is permitted, and they differ in authority.

## Layer 1: the contract

The signed BAA is the official source of truth for which features are covered. Eligible organizations can accept Anthropic's standard BAA in the Claude Console. One that requires negotiated or custom terms contacts the Anthropic sales team; Anthropic then executes the BAA and enables HIPAA readiness for it.

## Layer 2: the references

Whichever path produced the BAA, read these alongside it before PHI goes through a feature:

- The HIPAA Implementation Guide at `trust.anthropic.com/resources`, which shows covered features and details configuration and compliance requirements.
- The feature eligibility table, which marks whether each listed feature is eligible for HIPAA readiness.
- The PHI handling guidelines, for features that limit where PHI can appear.

## Layer 3: the runtime signal

A HIPAA-enabled organization may get a `400` like this one:

```json
{
  "type": "error",
  "error": {
    "type": "invalid_request_error",
    "message": "The requested features are not available for HIPAA-configured organizations: code_execution."
  }
}
```

The message lists what the API refused. There are two remedies: drop those features and retry, or, for a workload that needs them and doesn't require HIPAA readiness, run it in a separate organization.

## Point to remember for the exam

Layer 3 works in one direction. An error shows that a feature is ineligible, but a successful request proves nothing about coverage. The error is therefore no tool for catching uncovered features; that check belongs to layers 1 and 2.